**Q: I assume the Lucid connector for Claude has no way to export a document or look at the comments on it. Correct?**

No, it has tools for both, plus sharing. The Lucid connector's tool list in the Claude marketplace includes these five:

```
lucid_create_document_share_link
lucid_export_document_as_PNG
lucid_fetch_item_image
list_document_threads
list_document_thread_comments
```

As the names indicate, `lucid_export_document_as_PNG` exports a document in PNG format and `lucid_fetch_item_image` fetches an image of an item. For comments, `list_document_threads` lists a document's threads and `list_document_thread_comments` lists the comments in a thread. Sharing is handled by `lucid_create_document_share_link`, which creates a share link. The two comment tools have no `lucid_` prefix in their names.